A quick prompt test against the Claude Messages API doesn't call for application code or a `curl` body. Three typed flags describe the request: the model ID, the token limit, and the message object with its role and content.

```sh
ant messages create \
  --model claude-opus-5-6 \
  --max-tokens 1024 \
  --message '{role: user, content: "Name three prime numbers"}'
```

The command doing the work is `ant messages create`, part of the Anthropic CLI, which turns these flags into the request body.